# Lecture Notes: When Each File in an Agent Skill Comes Into Play

An Agent Skill on Claude Platform need not put all its content in front of Claude at once. The simplest Skill is one `SKILL.md` file, with metadata in YAML frontmatter and instructions in Markdown. A larger Skill is a directory whose bundled content Claude loads only when needed. This is progressive disclosure, and it turns `SKILL.md` into an overview that works like an onboarding guide's table of contents.

Anthropic's `pdf/` example sorts its files by when they are used:

| File | Role | When it is used |
|---|---|---|
| `SKILL.md` | Main instructions | Loaded when the Skill is triggered |
| `FORMS.md` | Form-filling guide | Loaded as needed |
| `reference.md` | API reference | Loaded as needed |
| `examples.md` | Usage examples | Loaded as needed |
| `scripts/analyze_form.py` | Utility script | Run, not loaded |

The `scripts/` folder also holds `fill_form.py`, which fills forms, and `validate.py`, which handles validation.

**What suits an as-needed file.** Material beyond the main instructions is a natural fit. The example's `pdf/reference.md` carries advanced PDF processing features, detailed examples and extra libraries. Its entry on `pypdfium2` describes a Python binding for PDFium, the PDF library from Chromium. A task that the main instructions already cover has no need of that entry.

**When to start moving content.** The working number is 500. A `SKILL.md` body of under 500 lines is recommended for optimal performance, and an author should split content into separate files as the body approaches that length.